An `agent.message` event in a Claude Managed Agents stream holds the agent's text inside `event.content`, a list of blocks. TypeScript code that reads the stream from `client.beta.sessions.events.stream(session.id)` iterates that list, tests each block with `block.type === "text"`, and takes the string from `block.text`. The `case` below belongs in a `switch` on `event.type`.

```typescript
case "agent.message":
  for (const block of event.content) {
    if (block.type === "text") {
      process.stdout.write(block.text);
    }
  }
  break;
```